Suppose a company has a cloud agreement and wants the model calls for Claude's PR reviews to pass through Amazon Bedrock, Microsoft Foundry, or Google Cloud's Vertex AI. Or suppose its platform team must control the review pipeline itself. Either need points to running the review in the company's own CI, and the tool for that is the claude-code-action. The managed Code Review service remains the faster start, but these two needs are the reasons to pick the action instead.